**Accepted forms of a `frameDomains` entry**

`_meta.ui.csp.frameDomains` is the list in which an MCP App's server declares the websites that a view (one rendered instance of the app's UI in Claude) loads in an `<iframe>`. Claude accepts each entry only as an `https` origin in one of three forms:

- Exact origin: `https://editor.example.com` matches that host on the default HTTPS port.
- Origin with a port: `https://editor.example.com:8443` matches that host on that port.
- Subdomain wildcard: `https://*.example.com` matches hosts below `example.com`, at any depth. Custom connectors, which users add by URL, don't use this form.

```json
{
  "_meta": {
    "ui": {
      "csp": {
        "frameDomains": ["https://editor.example.com"]
      }
    }
  }
}
```